**Q: I'm pretty new to this and want to begin a Convex app from nothing. Will Claude's Convex connector just create the project for me?**

No, it tells you how to create it. The Convex connector in the Claude marketplace has a tool named `start_convex_app` for starting a Convex app, and it returns three things: a scaffold command, template recommendations and setup steps. The scaffold command comes back as an instruction, because the connector's tools do not execute commands or modify projects. Running the command and following the setup steps happens outside the connector. If you later need Convex in a project that already exists, a different tool, `add_convex_to_existing_project`, covers that case.